**Two greenhouse commands arriving together**

"Open the roof vents" and "start the misters" came back in the same response, and the greenhouse controller that Anika wrote for a plant nursery handled only the first. Her loop assumed one tool call per reply.

What she saw is Parallel Tool Use in the Claude API: several tool calls in one response. She has two ways forward.

She can embrace it. Her loop then handles every call in the response, and she follows the result-formatting rules that keep parallel calls working. Those rules matter, so she formats results by them and not by her earlier habit.

She can also turn it off, because parallel calls can be disabled. For hardware where she wants to see the vents open before misting is requested, disabling suits her. For read-only sensor checks, she keeps parallel calls and formats their results by the rules.